**Q: I maintain an MCP library. Does each protocol feature come with its own messaging scheme, and where would a new kind of exchange be defined?**

Features share one small set of schemes. According to revision 2026-07-28 of the Model Context Protocol (MCP) specification, all core protocol features are built from the message patterns, which are the ways a client and server compose JSON-RPC requests, responses, and notifications into interactions. That revision has three: Request and Response, Multi Round-Trip Requests, and Subscribe and Notify.

A protocol revision that adds a pattern defines it on the specification's message patterns overview page, the same page that defines the existing three. When you move your library to a later revision, that page is where a new pattern would appear.